**My request for an MCP tunnel's certificates came back with a 403. Is there a more specific reason somewhere in the response?**

Check `error.details.error_code` in the response body. The Admin API's beta endpoint List Tunnel Certificates, `GET /v1/organizations/tunnels/{tunnel_id}/certificates`, can return the error code `sandbox_egress_restricted`, which comes with HTTP status 403 and is given as the value of that field.

It is not the only possible failure: like any method, this one can also return the general HTTP errors, so read the body instead of relying on the status alone. The endpoint is deprecated and will be removed after a migration window, with `/v1/tunnels` on the Claude API as its successor.